**Finding the switch for company-wide review rules**

Owen administers developer tools at a travel agency. The company is moving its shared review rules to a different repository, and he has searched GitHub's settings without finding where to point to it.

The control for the Claude Approvals organization policy is in Claude's admin settings. With an Owner role or the Claude Ship Admin permission, Owen opens **Organization settings > Claude Ship** at claude.ai/admin-settings/claude-ship and clicks **Edit** on the GitHub organization's row. There he can turn off **Organization policy**. Choosing another **Config repository**, the repository that holds the rules, is done by an Owner.

Beforehand, he removes `"@name"` and `org/<name>` references unless the new repository defines the same names. In repositories that will have no rules, he checks how GitHub treats stale approvals, stops requiring the **Claude Approvals** check, and afterward dismisses Claude's approving reviews on open pull requests.